`CMA_INFERENCE__API`, the variable for the `bedrock`-only setting `inference.api`, picks the Amazon Bedrock API that a self-hosted Claude Managed Agents server calls, and the AWS permissions follow from that pick. The default, `invoke_model`, goes with `bedrock:InvokeModel` and `bedrock:InvokeModelWithResponseStream`. The alternative, `messages`, is the Claude in Amazon Bedrock (`bedrock-mantle`) endpoint. With `messages`, the server's AWS role needs `bedrock-mantle:CreateInference` in place of those two permissions.